An `anthropic_access` event is written each time someone at Anthropic views an organization's data on Claude Platform, wherever Access Transparency covers that access. The people who review findings from automated safety monitoring at Anthropic are limited to one specialized team of approved reviewers. Their access depends on a single workspace setting being enabled, and that setting is Anthropic Human Review.